Cloud and self-hosted Claude Managed Agents sessions see their memory stores in the same place on disk, a subdirectory of `/mnt/memory/` that the system prompt describes to the agent. On a self-hosted environment (beta), your worker fills that directory: once it claims the work item for a session with attached stores, it downloads each one. The store "User Preferences" ends up in `/mnt/memory/user-preferences/`. The directory is the store's `mount_path`, written `mountPath` in Java and PHP and `MountPath` in C# and Go.